**Q: We moved our secrets to a new vault last night, and this morning every Compliance API call says `API key is invalid.` Did Anthropic revoke it?**

This particular 401 message (type `authentication_error`) points at the value you sent: it does not match any usable key. One way that happens is a secret getting truncated or altered when it is stored, which fits a vault migration. A key that was disabled or deleted produces a different message, `API key has been deactivated.`

Compare what your client actually sends with the secret you saved when the key was created. If the two differ, correct the client's copy. If the saved copy itself is wrong, you cannot look up the original, because the full secret is shown only once. Create a new key in that case.